**How retail staff become AI advocates**

A customer service representative who sees AI handling repetitive order status inquiries champions the tool, because it leaves time for complex customer issues. A category manager who sees an AI initiative aimed at the manual spreadsheet work blocking strategic assortment planning becomes an advocate. Both examples support the argument that starting from teams' frustrations, instead of leading with technology, builds trust and ties the AI strategy to real needs. Anthropic's Enterprise AI Transformation Guide for Retail calls this approach deep listening and sets it against technology evangelism.